Losing your certificate authority (CA) material to routine Argo CD cleanup is avoidable. If you run the MCP tunnel stack in Claude Enterprise with your own CA, a prune or cascading delete could take out the Secret for that CA when it's among the Application's manifests. The fix is placement: leave the CA's Secret out of the manifests that belong to the Argo CD Application.